**`anthropic-beta` values by gateway connection method**

`anthropic-beta` carries the capability values that Claude Code sends with a request, and how many a gateway gets depends on the connection. In the Anthropic Messages format, Claude Code sends the full set unless the developer sets `CLAUDE_CODE_DISABLE_EXPERIMENTAL_BETAS`. In the Amazon Bedrock or Google Cloud's Agent Platform format, it sends the subset that Amazon Bedrock and Agent Platform accept. Claude apps gateway sign-in gets that same subset.